**A custom tool keeps asking despite an allow rule**

Adding a custom tool to a Claude Agent SDK app's allow rules may not stop its calls from reaching `canUseTool`. The app then has two choices: decide the call in the callback, or change the tool's policy mid-session so the calls no longer arrive. The callback isn't guaranteed to see every call, because the `auto`, `plan` and `bypassPermissions` permission modes can approve one earlier in some cases. This pattern belongs to custom tools that the application has marked `always_ask`, which no allow rule approves.